Fresh information from the web and access to a remote MCP server are separate needs, and the Claude API addressed each with its own feature in May 2025. For linking to remote MCP servers straight from the Messages API, the feature was the MCP connector, released in beta on May 22, 2025. For giving Claude current web information, Anthropic had already shipped a tool on May 7, 2025: the web search tool.